**What an estimator sees before confirming a quote line**

Before confirming a line, an estimator needs to know where the estimate came from. Claude reports which path ran, and gives the model's document reference or says that the features were hand-entered or why no model exists. It names the drawing revision behind the features and any datum that was inferred alongside the stated ones. Each tolerance comes with its source and reading basis. The stock fit check and any flag, the setup-by-setup operations with their assumptions, the integrity result and `questions_for_estimator` are shown too. This per-line display belongs to Gate 3 of `rfq-to-quote` in the Claude for Manufacturing plugin.